`nodeSelector` is one of two values in the Claude Enterprise MCP tunnel Helm chart for running on tainted Kubernetes nodes, and its job is to keep the pods on those nodes. The other is `tolerations`, the value to set for tainted nodes in the first place. Both are chart values for `values.yaml`, and an edit on a running install has to be applied afterward.